**A clear tool name paired with an undocumented input**

A tool can have a name that an agent understands at once and still leave the agent guessing about what to send. In the sphere, standard deviation and pH tasks, the agent's feedback praised the tool's name as descriptive, then complained that its input carried no information about accepted syntax or supported operations and functions. The name was "calculator" and the input was `expression`. The feedback appears in the sample report of the Claude Cookbook's "Tool evaluation" Python notebook, published September 10, 2025, whose code uses `claude-sonnet-4-6`.